After her consultancy moved Claude for PowerPoint onto Microsoft Foundry, a slide designer noticed that the saved task routines she had enabled in her Claude settings were no longer available. She filed a ticket assuming that something had broken.

This behavior is expected. Those routines are Skills, reusable task recipes for Claude. When Claude for M365 connects through a third-party platform, such as Amazon Bedrock, Google Cloud Vertex AI, Microsoft Foundry, or an LLM gateway, Skills from Claude settings aren't available. Three other kinds are:

- built-in skills
- skills that the admin provides
- skills that the user uploads

The designer can rely on the built-in ones, ask her admin to provide a skill, or upload one herself. The feature comparison in "Use Claude for M365 with third-party platforms" lists the current status for each connection mode.